The `allowed_tools` grant `Read(/{repo}/**)` confines the `Read` tool to the repository path in the Claude Cookbook scheduled repository reviewer, both in the notebook and in the companion script. It is one of two scopes on reads in this Python Claude Agent SDK recipe: reads also still follow the file access of the user the job runs as. Run the deployment under a user whose access is limited to what the review needs.